Playground experiments, Claude API requests, Claude Agent SDK applications, and Claude Managed Agents usage all reduce one shared balance when they run in the Claude Console organization that receives a Max, Ultra, or Team plan's API credits. A single busy project therefore uses up credits that the other projects draw from too. To put a ceiling on it, give that project a workspace of its own and set the workspace's spend limit.